A frontend developer lets Claude Code work in auto mode in VS Code. Claude often changes files through Bash commands, for example by running a formatter or a rename script. He kept a second terminal open and ran `git status` by hand to find what those commands had touched.

Review Session Changes, the VS Code view of a session's file changes, now covers them. Claude Code 2.1.348 (December 15, 2026) added files that Claude changes with Bash commands in auto or bypass permissions mode to Review Session Changes.

He can open Review Session Changes after the task and see the files changed by shell commands there. Two conditions apply: the addition covers auto mode and bypass permissions mode, and it works only in Git repositories. In a folder that isn't a Git repository he still needs his own check.